**Q: Our config script got a 409 `conflict_error` while changing an OpenTelemetry destination in the Claude API. The JSON looks fine to me, and a teammate was editing around the same time. What happened?**

Your teammate's edit is the likely cause. The beta Update a Telemetry Destination endpoint, `POST /v1/organizations/telemetry_destinations/{destination_id}`, returns a 409 `conflict_error` when another request changes the same destination while your update is running.

Recovery has two steps: read the destination again, then retry the update. Reading first shows you what the destination looks like after the other change, so your script can build its retry from current values. Handle the 409 this way in any automation that may run alongside other writers to the same `tdst_...` destination.